An effort curve plots eval score against the effort setting of a Claude model. Each model family has its own curve, so a shape measured on one family should not be assumed for another. The curves are also not always monotonic. Measured cases include a family whose medium effort outscored its high effort, and a score curve with a knee that stays invisible when only the endpoints of the effort range are sampled.